`marketing-claims-review`, a skill in Anthropic's claude-for-legal product-legal plugin, instructs Claude to extract every claim from a piece of marketing copy and put each one in one of five classes: puffery, factual, comparative, implied or absolute. Every claim that is not puffery then gets a substantiation check, meaning a look at whether evidence supports it, along with a suggested fix. The output goes claim by claim with a call on each, and it includes a suggested revision if the copy is short enough.